The Claude in Chrome pilot, announced in August 2025, was meant to feed into Anthropic's safety work. Anthropic said it would use insights from the pilot to refine its underlying models and its classifiers for prompt injection, the attack in which hidden instructions trick an AI into harmful actions. The plan depended on uncovering real-world examples of unsafe behavior and new attack patterns not present in controlled tests. With those, Anthropic intended to teach its models to recognize the attacks and account for the related behaviors, and to ensure safety classifiers would pick up anything the model itself misses.